**The 400 error risk on models with preserved thinking**

Preserved thinking raises the stakes of editing a prompt that has already been used in a Claude API conversation. On models with preserved thinking, three kinds of edit are risky: a change to the tools, a change to the system prompt, and a change to an earlier message. After any of them, a request that passes thinking blocks (Claude's earlier reasoning) back to the API can be rejected with a 400 error, which is a worse outcome than a prompt cache miss.